A developer runs a homework-help app that sends easy questions to a small, inexpensive Claude model and hard ones to a larger model. Word problems with several steps keep going wrong, and she wonders whether only the biggest models can work a problem out before replying.

The feature she wants is thinking, and it is available on every Claude model. Thinking lets Claude reason through a problem before it answers, the way a person uses scratch paper: it restates the problem, tests approaches, checks results and drops paths that fail. The supported list includes `claude-haiku-5-5` and `claude-haiku-4-5-20251001` as well as `claude-sonnet-5-6` and `claude-opus-5-6`.

Both of her tiers can therefore reason before answering. Each model has its own default and its own accepted values for the Messages API `thinking` field, so she checks those for the two models she routes to.